**Do things outside my application code count when I decide if we need a preserved-thinking migration? Thinking of our outbound proxy and some URLs in old messages.**

Yes, both count as indirect edits. On models with preserved thinking, such as Claude Fable 5.1 and Claude Mythos 5.2, the Claude API checks each replayed `thinking` block against the `system` prompt, the set of `tools` and the messages before it. A proxy can alter those parts of a request on the way to the API. A URL can stay the same in your code while the bytes behind it change. Either way, your integration has changed something already sent. Only declare "nothing to migrate" once you've ruled out these paths, along with an unpinned MCP tool list.